A measured latency search for a Claude API workload, which compares many latency changes on an eval, opens with two stages. Stage one is agreeing the plan: which levers (latency changes) are in, which are out and why, the budget, and the cost limit. Stage two runs the baseline, meaning the current setup, writes down five decision rules, and prices the plan while holding back the final re-run.